For Claude to work with a file such as `report.txt` in the Claude Academy command-line chatbot, it needs a way to see what the document says and a way to change it. Each ability is offered as its own tool: a read tool for a document's contents and an update tool for a document's contents. Both tools come from the project's MCP server, which is built in the course "Claude with Google Cloud's Vertex AI".